Running sessions do not continue past a Delete project call. When a Claude Enterprise organization uses this Compliance API endpoint to delete a project in claude.ai's new projects experience (one ongoing conversation that holds remote sessions instead of chats), a session of the project that is running stops. Once the call succeeds, the API no longer returns what was deleted, and the stored content is then erased. The exception is content that the delete can leave, such as artifacts that the sessions published and files that the sessions left on users' computers.